Keeping a copy of what Claude did during a scheduled task's runs means fetching the transcripts while the task still exists. A user may delete the task whenever they choose. That deletes the sessions its runs started, puts them beyond recovery through the API, and leaves no record in the Activity Feed. The safeguard for a Claude Enterprise organization is a recurring export job against the Compliance API's remote session endpoints, covering each transcript the organization must keep.